A deputy general counsel is tempted to give vague answers during setup to save time, and she wants to know whether it matters. In the corporate-legal plugin from Anthropic's claude-for-legal repository it does, because every command in the plugin reads from the configuration that the cold-start interview writes. The cold-start-interview skill warns that a generic configuration gives generic output: a default materiality threshold, a default issues-memo format, a default consent style and a default closing-checklist structure. It says the more specific the answers, meaning her real materiality cuts, her real resolution language and her real house format, the more the outputs "will look like they came from your desk." In practice she should describe how she actually runs M&A, board, public company or entity work when the interview asks.